At a game studio, Darnell is writing a dropdown for an admin tool. When a teammate attaches an automated build agent to a Claude Platform workspace, the dropdown should offer only access levels that the API will take, and he doesn't want to guess the spellings.

The Claude API call that adds a service account to a workspace, `POST /v1/organizations/workspaces/{workspace_id}/service_accounts`, takes the level in its `workspace_role` body parameter. That parameter has the type `NoBillingWorkspaceRole`, which allows exactly four values:

- `"workspace_admin"`
- `"workspace_developer"`
- `"workspace_restricted_developer"`
- `"workspace_user"`

Darnell fills the dropdown with these four strings and sends the selected one as `workspace_role`, together with `service_account_id`. The tool authenticates with an OAuth access token that has the `org:admin` scope, since Admin API keys are not accepted for this endpoint.